**Forty quiz hosts, one definition**

Every week, forty pub-quiz hosts request a fresh round of fact-checked questions from a trivia app. The developer's first draft defines the question-writing helper from scratch inside each request, then fails anyway because it never says where the helper should run.

Claude Managed Agents, a beta product, expects a set order. First create an agent, which holds the model, system prompt, tools, MCP servers and skills. Next create an environment, the configuration for where work runs, either a cloud sandbox or a self-hosted one. Only then start a session, because a session references both.

The draft's repetition is also unnecessary. An agent is created once and referenced by ID across sessions. The developer stores that ID, and each host's request starts a new session pointing at the same agent, giving forty sessions from one definition.